**`self_hosted` Managed Agents environments on Claude Platform on AWS**

A `self_hosted` environment in Claude Managed Agents runs the agent's tools on a worker that the developer operates. On Claude Platform on AWS, two details differ. First, the worker authenticates with IAM and does not use an environment key. Second, sessions there cannot attach memory stores, so a design that relies on attaching one does not carry over to that setup.